**"Limited Developer" in the Claude Console sounds basically read-only. I assume they can't touch API keys?**

They can. Despite the name, the Limited Developer role in the Claude Console includes real management permissions. A Limited Developer can:

- use the playground and Claude Code
- manage API keys and webhook endpoints
- view usage and cost data
- manage vaults and credentials
- view MCP tunnels

So treat it as a role with control over keys, webhook endpoints, vaults, and credentials. The "limited" part shows up in comparison with the Developer role, which additionally can view session traces and download files. If you want a role that cannot even see API keys, the User role is explicitly barred from viewing them.